**`sendNewContactInvitation` (Zoom Team Chat API)**

`sendNewContactInvitation` is the operation ID of the Zoom Team Chat API call that sends a new contact invitation. It is the only operation filed under the Invitations tag, one of the 16 tags that group Team Chat endpoints. The listing appears in the Team Chat reference of the partner-built Zoom plugin, inside the `rest-api` skill of the anthropics/knowledge-work-plugins repository. The call is a POST, and its path carries a `{userId}` parameter.

```
POST /chat/users/{userId}/invitations
```